The SingleStore plugin for Claude Code carries the developer tier "Verified" in the Claude plugin marketplace. According to the marketplace, Verified plugins come from developers whose identity Anthropic has verified. The developer in this case is SingleStore, which made the plugin and offers it as the official SingleStore plugin for Claude Code.